The DocuSign API, as described in `docusign-routing.md`, a reference file of the job-post-builder skill in Anthropic's Small Business plugin, accepts a document from only two places. One is a template that already exists in the DocuSign account. The other is a URL that the API can fetch without credentials. The same reference states that the API does not accept file uploads.